Rational drug design, in the words of Sarah Kummerfeld of the Garvan Institute of Medical Research, "is actually becoming a reality." In Anthropic's customer Q&A, Garvan's Chief Scientific Officer described two steps. Large language models can help identify a target, and protein structure prediction tools then allow researchers to design new antibodies. The result, she said, is that researchers can come to the lab with a very specific hypothesis where they once had to do a lot of trial and error.